When Claude's calls to a design-asset library fail, the agency's developer has been restarting components at random and hoping one restart helps.

A Claude Enterprise MCP tunnel has three points of failure to check in order, using the last 15 minutes of the `tunnel-client` and `mcp-proxy` logs. First is the tunnel client's connection to Anthropic. Second is the TLS handshake between Anthropic and the proxy, which logs `tls handshake failed` or `refused inner TLS handshake` when it fails. Third is the proxy's routing to your MCP server, which appears as `request completed` with the server's status or as a proxy error.

If the logs show nothing for the request, do the organization, certificate, and route checks in the case "Adding the connector fails, or no tools appear." Research preview tunnels in claude.ai require release 3.0.0 or later.